The `disabled` state that a Claude Managed Agents (beta) webhook endpoint enters automatically can be undone. This holds for each of its three causes: a `3xx` redirect response, a URL resolving to a non-public IP address, and sustained delivery failures. Resolve the problem, then re-enable the endpoint in the Claude Console, unless you have already replaced it with a new one. Events that were emitted while it was disabled are not replayed.